Terraform plan files end up containing anything written in the `provider "anthropic"` block. For that reason, a Claude API key or token must never be typed into it. The Anthropic Terraform provider has other ways to find a credential: the block can name a profile with its `profile` argument, or the provider can use the active login from `ant auth login`.